Break share is the share of conversations in which an edit to earlier content invalidated `thinking` blocks on a Claude API model with preserved thinking, such as Claude Fable 5.2. A preserved-thinking migration uses it to show the effect of a change, giving the value before and the value after. Changes are delivered as one diff per cause, and the diffs are numbered in the order in which they are applied.